# Worked example: extracting a contact with the Rust SDK

A sales tool written in Rust needs four values from an incoming email. Structured outputs on the Claude API fit this job: with JSON outputs, the request carries a schema in `output_config.format`, and Claude replies with JSON that follows it. The Rust SDK builds that schema from a struct.

One command sets up the crates, switching on the `schemars` feature of `anthropic` and the `derive` feature of `serde`:

```bash
cargo add anthropic schemars serde --features anthropic/schemars,serde/derive
```

The struct derives `Deserialize` from serde and `JsonSchema` from the `schemars` crate, and its name goes into `parse()`:

```rust
use anthropic::{
    Client,
    types::messages::{MessageCreateParams, MessageParam, Model},
};
use schemars::JsonSchema;
use serde::Deserialize;

#[derive(Debug, Deserialize, JsonSchema)]
struct ContactInfo {
    name: String,
    email: String,
    plan_interest: String,
    demo_requested: bool,
}

#[tokio::main]
async fn main() -> anthropic::Result<()> {
    let client = Client::from_env()?;

    let prompt = "Extract the key information from this email: \
        John Smith (john@example.com) is interested in our Enterprise plan \
        and wants to schedule a demo for next Tuesday at 2pm.";
    let question = MessageParam::user(prompt);
    let params = MessageCreateParams::builder()
        .model(Model::ClaudeOpus5_6)
        .max_tokens(1024)
        .messages([question])
        .build();
    let response = client.messages().parse::<ContactInfo>(params).await?;
    println!("{:?}", response.parsed_output?);
    Ok(())
}
```

Nothing in `params` mentions a format. The SDK transforms the schema of `ContactInfo`, sends it as `output_config.format`, and places the deserialized struct in `parsed_output`. The program prints:

```text
ContactInfo { name: "John Smith", email: "john@example.com", plan_interest: "Enterprise", demo_requested: true }
```

Two points matter as the struct grows. The generated schema is standard JSON Schema, but it remains subject to the API's JSON Schema limitations and complexity limits. The API also compiles the schema before Claude starts running, so a large schema can add latency to the request.